**Certificate checks stay on for Anthropic-managed git**

Turning off TLS verification on a Claude Code self-hosted runner (public beta, Team and Enterprise plans; v2.1.283 or later) leaves verification in force for Anthropic-managed git. In the session and in `command` hooks, `http.<url>.sslVerify=true` entries cover Anthropic-managed git, and `http.sslVerify=false` skips checks for other hosts. If the session has a repository on Anthropic-managed git, `checkout` and `post-session` hooks receive that pair of settings as well. The runner verifies whatever certificate it is presented during its own clone and fetches. This configuration replaces the environment variable that the operator set, `GIT_SSL_NO_VERIFY`.